**Wildcards in Claude Code's `sandbox.filesystem` lists**

The `sandbox.filesystem` setting in Claude Code holds arrays of paths, namely `allowWrite`, `denyWrite`, `denyRead`, `allowRead`, and `ask`, that control what sandboxed commands can read and write. On macOS, entries in these arrays can use the wildcards `*`, `?`, and `**`. Linux and WSL2 support them in fewer places. On those platforms the lists for writes accept only a trailing `/**`, while the lists for reads also accept other wildcards that come after the first directory name of the entry's full path.